**Five to ten hooks in a Claude Code plugin**

When a Claude Code plugin has 5-10 hooks in total, the logic is simple and configuration should be centralized, the plugin-structure skill (plugin-dev plugin, anthropics/claude-plugins-official) advises keeping every definition together. Scripts such as `validate-write.sh` go in `hooks/scripts/`, and a lone `hooks/hooks.json` lists hooks under event names, shown here with the entries elided:

```json
{
  "PreToolUse": [...],
  "PostToolUse": [...],
  "Stop": [...],
  "SessionStart": [...]
}
```

This single-file arrangement is named monolithic configuration.